**Sending a post-tool objection to Claude rather than ending the turn**

In Claude Code, a turn that stops with a warning line in the chat can be the work of a `PostToolUse` prompt hook whose model answered `ok: false`, because that is the default handling. If you would rather have Claude read the reason and keep going in the same turn, enable the hook's `continueOnBlock` field.

```json
{
  "hooks": {
    "PostToolUse": [
      {
        "hooks": [
          {
            "type": "prompt",
            "prompt": "Check whether any errors need to be addressed: $ARGUMENTS",
            "continueOnBlock": true
          }
        ]
      }
    ]
  }
}
```